The Neon connector is a listing in the Claude marketplace on claude.com, where it carries the tagline "Postgres, Object Storage, Managed Better Auth, and more". Once it is added to Claude, a user can manage Neon projects directly through Claude, giving instructions as natural language commands. According to the listing, those commands cover work such as running SQL, creating branches, querying logs and searching the Neon docs.